**Schema note: why our stored Claude token counts carry a model column**

*Context.* Our prompt library for the Claude API keeps a token count beside each saved prompt. Tokens are the units into which text is encoded before Claude processes it. The first draft of the table held one count per prompt.

*Change.* The table now holds one count per prompt and model pair.

*Reason.* A count is a property of the text and the model together. How many characters a token represents depends on the Claude model, and on the language of the text as well. Claude 4.7 and later models and Claude Mythos Preview use a newer tokenizer, and it produces approximately 30 percent more tokens than earlier models do for the same text. A count recorded on an earlier model is therefore too low for them.

*Illustration.* Take an English prompt of 7,000 characters.

| Model group | Rough reasoning | Approximate tokens |
|---|---|---|
| Models before the newer tokenizer | 7,000 divided by about 3.5 characters per token | 2,000 |
| Claude 4.7 and later, Claude Mythos Preview | about 30 percent more | 2,600 |

Both rows are estimates. The 3.5 figure belongs to the first row only, and only to English.

*Alternative considered.* We could have kept a single count and multiplied it by 1.3 for the newer models. We rejected this because 30 percent is approximate, and the table is meant to hold exact values.

*Rule for filling the column.* Each value comes from token counting, run with the model named in that row. When we plan to use a prompt with another model, we add a row and count again instead of copying an existing number.